**Where does the compaction summary live between my Claude API requests? I assumed there'd be a stored ID to reference.**

It travels with your messages. Server-side compaction results are returned in the API response and round-tripped statelessly: threshold compaction puts the summary in a `compaction` block, you append the response content to your history, and you send it back on the next request. The API then drops the content before that block and continues from the summary.

Threshold compaction is eligible for zero data retention (ZDR), with restrictions applying to Covered Models. The feature is in beta and is enabled on the Messages API with the `compact_20260112` edit in `context_management.edits` plus the `compact-2026-01-12` beta header.